An engineering manager is still waiting on access to real business data and wonders whether work on automated agent testing has to wait too. Anthropic's article "Don't let infrastructure slow down your agent build" recommends starting without it: build the evaluation harness on synthetic data, in parallel with work on the rest of the agent stack. An evaluation harness is the component that runs test cases against the agent and scores the results in a scalable way. The harness stays useful once the agent is live. After launch, the team can reuse it as a regression test whenever it changes the model, the prompt, or a tool.